A logistics company builds a route-planning assistant on the Claude API for its dispatchers. The engineering lead receives Anthropic's email approving the company's program application and tells the team that the work is done. Nothing in their workspaces has changed, though, and a developer asks why.

The application was for Enterprise Frontier Safeguards (EFS), a beta program that only companies approved by Anthropic can turn on. Approval grants eligibility and nothing more. EFS stays off until the company does two further things: it accepts the EFS terms, and it sets up a workspace.

On Claude Platform, the lead opens **Enterprise Frontier Safeguards** under **Programs** in the Verification Portal, Anthropic's site for applying to programs, and clicks the setup button, such as **Finish setup**. The prompts lead to the terms, and the workspace setup remains to be done after that.